**My recall went down after entity resolution in the Claude Cookbook knowledge graph notebook. So the resolver is broken and I should rewrite its prompt?**

A drop like this can be a scoring artifact rather than a resolver bug. Entity resolution merges name variants into one canonical form, and the resolver sometimes picks a verbose one such as "Neil Alden Armstrong". If `alias_map.json`, the file that normalizes variants to the hand-labeled gold names, doesn't cover that form, a name that matched gold before resolution stops matching afterward. Resolved recall then falls although the entity was found. The fix is on the scoring side: extend `alias_map.json` whenever you see a canonical form that the scorer doesn't recognize.